Three apps ship in the Cardputer Buddy bundle that Anthropic's cwc-makers plugin installs on a Cardputer-Adv. The one that acts as a Bluetooth Low Energy (BLE) client for the Hardware Buddy in Claude Desktop is `claude_buddy.py`. The other two are `hello_cardputer.py` and `snake.py`. On the device, all three files are kept in the directory `/flash/apps/`.